**Changing working directories from a Claude Code hook**

Claude Code's set of working directories can grow or shrink when a `PermissionRequest` hook approves a tool request. The hook lists the paths as strings in an array named `directories`, sets a `destination` for the change, and puts the entry in the `updatedPermissions` field of its `"allow"` decision. The entry's `type` picks the direction: `addDirectories` to include the paths as working directories, `removeDirectories` to take them out.